**Q: Our build runners have no API key, but they're set up for Anthropic's Workload Identity Federation. Will that interfere with `ant` on Claude Models on Google Cloud (Anthropic managed)?**

Yes. Anthropic's Workload Identity Federation environment variables outrank the `ant` CLI's Google Cloud settings, so having no API key isn't sufficient. Unset all five before running `ant` against this platform:

```bash
unset ANTHROPIC_FEDERATION_RULE_ID ANTHROPIC_ORGANIZATION_ID \
  ANTHROPIC_SERVICE_ACCOUNT_ID ANTHROPIC_IDENTITY_TOKEN \
  ANTHROPIC_IDENTITY_TOKEN_FILE
```

Then run `ant auth status` and confirm that `Google Cloud` is the active credential. The same precedence applies to `ANTHROPIC_API_KEY`, `ANTHROPIC_AUTH_TOKEN` and `ANTHROPIC_PROFILE`, so check the runner for those while you're there, and install the latest `ant` (1.43.0 or later).